**Spatial reasoning and counting in Claude vision are approximate**

Spatial reasoning and counting are two Claude vision abilities that yield approximations. On the spatial side, the coordinates and localization that a model such as Claude Opus 5.6 outputs need verifying before anything depends on them. On the counting side, the model can estimate how many objects a picture holds, but the figure might not be precisely accurate. Large numbers of small objects are the case where counts are most likely to be off.